"Tool use with Claude" is a module of the Claude Academy course "Claude on Google Cloud", which covers Claude through Vertex AI. Following an introduction and a project overview, it teaches tool functions, tool schemas, handling message blocks, sending tool results, multi-turn conversations with tools, implementing multiple turns, and using multiple tools. Later lessons cover the batch tool, tools for structured data, the text edit tool and the web search tool. A quiz on tool use ends the module.